**Q: New here, and the API names blur together for me. Finance asked for a monthly breakdown of our token consumption and what it cost. Nobody cares about commits or adoption charts. Where do I start?**

Start with the Usage and Cost Analytics API, whose job is tracking token usage and costs for your organization. It serves both Claude Console and Claude Enterprise organizations, so it fits whichever product you manage.

The two similarly named APIs are product analytics tools. The Claude Code Analytics API covers developer productivity, such as sessions and pull requests. The Claude Enterprise Analytics API centers on engagement and adoption, and it also includes cost and usage reports.

On Claude Enterprise, an Analytics API key (created in claude.ai, with the `read:analytics` scope) works with the Usage and Cost Analytics API. The guide is at https://platform.claude.com/docs/en/manage-claude/usage-cost-analytics-api.